Mei maintains a fitness studio's class portal. She has just moved the live classes from a full-page Zoom meeting to one embedded in the schedule page, copying her join options across, and now joining a protected class no longer works. She suspects that one field is at fault.

The zoom-meeting-sdk-web skill in the partner-built Zoom plugin, kept in Anthropic's knowledge-work-plugins repository, puts this first among its key gotchas for the Zoom Meeting SDK for Web: the password parameter is spelled differently in the two views. Client View, the full-page option, takes `passWord` with a capital W. Component View, the embeddable option, takes `password` in lowercase. The skill also names the wrong password field as a common failure point for Component View.

Mei's copied code still says `passWord`, so she changes it to the lowercase form:

```ts
await client.join({
  signature,
  sdkKey,
  meetingNumber,
  userName,
  password,
});
```